Claude Desktop v1.37937.0 (2026-08-25) gave the Code tab on third-party (3P) deployments several features that the standard app already had. They were the Files panel with Show in Files, emoji autocomplete and inline prompt suggestions in the composer, interactive MCP (Model Context Protocol) app widgets in the conversation, and the ability to let Claude read output from the integrated terminal panel.